**Attaching a bucket in a single Admin API request**

A platform setting up Enterprise Frontier Safeguards (EFS) for customers on Claude Platform may see its attempt to attach a bucket or key to a workspace rejected. That refusal occurs when the workspace still has Anthropic Human Review on. The remedy combines two changes: attaching the bucket and switching Human Review off. Both storage fields go into the same request, and that request is made through the Admin API.